Felix, a solo developer on a Max plan, has two API keys that Claude should use in his Anthropic-hosted Claude Code cloud environment while they stay off the session's VM. Network secrets do this, and each one is added separately.

At claude.ai/code he opens the environment for editing and selects the **Network secrets** row in the **Edit cloud environment** dialog. He selects **Add secret**, fills in the form, and selects **Add**. That click saves the secret, so the dialog's **Save changes** button isn't needed. The secret then appears in the list with its hosts, and he repeats the steps for the second key.

Two limits matter afterward. The value can't be viewed again once saved. If Felix mistyped a host or needs different ones, he has to delete the secret and add it again.